**Is `session_created` a safe trigger for first-time logic?**

*My `spawn-runner` hook needs to know when it sees a Claude Code session for the first time. I assumed every session starts with `session_created`.*

That assumption doesn't hold. In Claude Code self-hosted environments (public beta on Team and Enterprise plans), `CLAUDE_RUNNER_SPAWN_REASON` gives the hook the cause of each spawn request, and `session_created` does mean the first spawn request for a new session. Not every session reaches your hook that way, though. After a fixed-fleet or standby runner held the session, the first request your hook sees can carry `runner_lost` instead.

So don't rely on `session_created` to spot a session's first request. When it does appear, there is nothing to check. The variable requires Claude Code v2.1.318 or later on the orchestrator.